**Allowlists and resource limits: two controls layered on isolation**

An allowlist and resource limits are controls that a Claude API bash tool implementation adds on top of isolation in a container or virtual machine. The allowlist names the commands that may run, and each command is validated against it before execution. It is preferred to a blocklist, which misses any command it didn't anticipate. Resource limits apply to the shell process and cover CPU, memory and disk; `ulimit` is one example of how to set them. Neither control removes the need for the isolated environment.